**Forum thread: streaming with client-side fallback in the C# SDK**

*Question.* I stream responses with the C# SDK and use the beta client-side fallback middleware, which should retry refused requests on my list of models. Two things look wrong. A setting on one fallback entry (my configuration for one listed model) has no effect, and yesterday a stream ended in a refusal although my list had models left.

*Answer.* Both come from streaming.

In a stream, the C# middleware reads two things from an entry: `model` and `speed`. The TypeScript, Java and Ruby SDKs behave the same way. Move your setting onto the request, or make that one request non-streaming.

For the refusal, the middleware can continue a stream only when it has a credit token, and some refusals come without one. The exact cases differ from SDK to SDK. Your code can resend the request with streaming off, or deal with the refusal directly.

*Follow-up.* How do I confirm what happened on a given call?

*Answer.* Start with the response. Its `model` field and its `fallback` blocks tell you which models ran. To see whether the fallback credit applied, look at `usage.fallback_credit`, and do that on a non-streaming response. If you want a record of the requests themselves, add your own SDK middleware and register it after the fallback middleware. From that position it sees every request, so each attempt can be logged.